**New to all this. What do I install to call Claude from Python, and how do I get started once it's installed?**

Install the Anthropic Python library, whose package name is `anthropic`. From a terminal, run `pip install anthropic`. Inside a notebook cell, use the form with a percent sign:

```python
%pip install anthropic
```

Next, import the `Anthropic` class and create a client, which is the object your code uses to send requests to the Claude API:

```python
from anthropic import Anthropic

client = Anthropic()
```

This is the setup in the Claude Cookbook recipe for summarizing web pages with Claude Haiku. Later in that recipe, the same `client` generates the summary through `client.messages.create`.